Dana, a purchasing agent at a small machine shop, has three quote request emails drafted in her chat and a meeting in five minutes. She types "send them out" and expects the messages to leave.

In the supplier-quote-request skill of the Claude for Manufacturing plugin, a rule called the send gate leaves every send to the buyer. Her request gets the drafts back with a plain statement: "Here are the three drafts. I haven't sent anything — send each from your own mailbox."

The skill drafts, tracks and compares, while the buyer sends every email. It tells Claude to call no send tool and to treat M365 as read-only. The reply must never say *sent*, *issued*, *went out* or *delivered* about an email Dana has not reported sending. She sends each draft herself.